**Side by side: the KMS wizard and `aws kms create-key` for a CMEK key**

Claude Platform on AWS accepts an AWS KMS key for customer-managed encryption keys (CMEK) whether it was built in the AWS KMS console or with the AWS CLI. Both routes start from a key policy you have already written, and both create the key in the AWS account that hosts your organization, in the workspace's region.

The CLI route is one call, with the policy saved as `key-policy.json`:

```bash
aws kms create-key \
  --region <REGION> \
  --description "Anthropic CMEK" \
  --key-usage ENCRYPT_DECRYPT \
  --policy file://key-policy.json
```

| Concern | Console | CLI |
| --- | --- | --- |
| Region | Switch region before clicking **Create key** | `--region <REGION>` |
| Usage | **Configure key**: Encrypt and decrypt | `--key-usage ENCRYPT_DECRYPT` |
| Policy | **Edit key policy**: replace all of it | `--policy file://key-policy.json` |
| ARN | Open the key in **Customer managed keys** | `KeyMetadata.Arn` in the output |

The wizard has more stops. It moves through **Configure key**, **Add labels**, **Define key administrative permissions**, **Define key usage permissions**, **Edit key policy** and **Review**, where you click **Finish**. **Configure key** also needs Symmetric as the key type, KMS as the key material origin and Single-Region key as the regionality. **Add labels** takes an **Alias** such as `anthropic-cmek`.

Nothing is selected on the two permissions screens. Key administrators, key users and **Other AWS accounts** all stay empty, because your policy already gives the AWS account full admin control and grants the required access.

Whichever route you take, copy the key's ARN for the person who adds the key in Claude.